Reaching Claude through `bedrock-runtime` means using the legacy Amazon Bedrock integration. That route provides global and regional endpoints, but it lacks support for certain features, so a developer should confirm that a needed feature works there. The matching SDK client is `AnthropicBedrock`. Its name resembles `AnthropicBedrockMantle`, which is a separate client and not the one for this legacy path.